**One-shot prompting for Claude image analysis**

One-shot prompting for images means giving Claude a single solved example inside the Claude API message. For a counting task, the message includes an image whose count is known, states the correct answer for it, and then asks about the target image. The example serves as a reference point for the type of analysis wanted, which can improve accuracy.